**Q: I set up the Product Counsel plugin from Anthropic's claude-for-legal repo a while ago and now need to swap one escalation contact. Do I have to go through the whole setup interview again?**

No. The product-legal plugin in the GitHub repository anthropics/claude-for-legal includes a customize skill, which you run by typing `/product-legal:customize`. It changes one thing in your product counsel practice profile, the saved configuration that describes how your team reviews launches. You skip the cold-start interview, which is the plugin's first-run setup, and you don't need to hand-edit YAML. Escalation contacts are one of the things it adjusts. It also handles risk calibration, the launch review framework, marketing claims posture and matter workspace paths.